**Q: What's the easiest way to retry when Zoom answers with a 429?**

The Zoom plugin's rate limiting guide, in Anthropic's knowledge-work-plugins repository, calls exponential backoff with jitter the simplest retry strategy for 429 responses. Each wait doubles, and a small random amount, the jitter, is added to it. The guide's JavaScript example, `callZoomAPI(url, options, maxRetries = 5)`, handles per-second limits this way:

```javascript
const baseDelay = Math.pow(2, attempt) * 1000;
const jitter = baseDelay * 0.2 * Math.random();
const delay = baseDelay + jitter;
```

The `attempt` counter starts at 0, so the first base delay is 1,000 ms, and the jitter adds up to 20% of the base delay. After the last attempt, the function throws "Max retries exceeded for Zoom API".